Evidence that a first-party product surface keeps its prompt cache does not establish that a Claude API customer will see the same behavior. The two are served along different paths, so the observation cannot be carried over. A developer who comes across a claim of that kind should test it against the API directly, a check known as an API-side probe.